How small can a tool be when its only job is to put the agent's words on screen? A developer building a catering quote app wants her long-running Claude Fable 5 agent to post drafted menus in the chat pane mid-job. The `send_to_user` pattern needs one required string, `message`:

```json
{
  "name": "send_to_user",
  "description": "Display a message directly to the user. Use this for progress updates, partial results, or content the user must see exactly as written before the task finishes.",
  "input_schema": {
    "type": "object",
    "properties": {
      "message": {
        "type": "string",
        "description": "The content to display to the user."
      }
    },
    "required": ["message"]
  }
}
```

On each call, the app renders the input directly in its interface and returns only a simple acknowledgement as the tool result. The agent's turn continues. She also adds a system prompt instruction about when to use the tool, because Claude Fable 5 rarely calls it without one.